A computer science student, Tomás, starts the server for his first Zoom chat bot, opens its callback address in his browser, and sees "Cannot GET /webhook". He assumes he broke something. The Team Chat troubleshooting guide in the Zoom plugin for Claude, from Anthropic's knowledge-work-plugins repository, says this behavior is normal. Webhooks are POST-only, while browsers send GET requests, so a browser visit is not a valid test. The guide recommends testing with a curl POST that carries a JSON body:

```bash
WEBHOOK_BASE_URL="http://YOUR_DEV_HOST:4000"

# Use POST instead
curl -X POST "$WEBHOOK_BASE_URL/webhook" \
  -H "Content-Type: application/json" \
  -d '{"event":"test"}'
```

Tomás puts his development host in place of `YOUR_DEV_HOST` and runs the command to exercise the endpoint with the method it accepts.